`title` and `metadata` are editable fields of a session in the Claude Managed Agents beta. UpdateSession changes them after the session has been created, using the `POST` method on the session's own path.

```
POST /v1/sessions/{session_id}
anthropic-beta: managed-agents-2026-04-01

{"title": "Release notes draft"}
```

Not every session field is this flexible. The same endpoint rejects `vault_ids`, which is create-only, and it cannot add a `budget` to a session that lacks one.